Structured outputs, the Claude Platform feature that makes Claude's response follow a JSON schema, do not support every JSON Schema feature. A request whose schema uses an unsupported feature returns a 400 error, so those features must come out before the schema is sent. Keywords that aren't part of JSON Schema at all should be removed too. OpenAPI's `nullable` is one example of such a keyword.